**New to TRES Finance here. What does the ERP Pre-Sync export actually contain?**

ERP Pre-Sync belongs to the ERP Reports category and has the API type `PRE_SYNC_JOURNAL`. The report catalog of the tres-report-advisor skill, shipped in the TRES Finance plugin for Claude Code, describes 2 tabs: Chart of Accounts Summary and raw_data, the latter with 58 columns. Among the key columns, TX Hash, Date and Classification identify the transaction, while Debit Account, Credit Account, Debit Amount and Credit Amount show the entry. The remaining key columns are Configuration Status, Missing Account Flag, Fiat Value and ERP Document Type.